Lumnia is a plugin listed in the Claude marketplace for people who are looking for a law firm. According to its listing, it covers three tasks that a user can carry out inside Claude: drafting a legal request, putting together a shortlist of law firms, and comparing the proposals that those firms submit.